**Reaching agent view from either vim mode in Claude Code**

Vim users sitting in NORMAL mode with an empty prompt once had no arrow-key route to their background sessions: the key had no effect and the footer gave no hint, as both existed only in INSERT mode. Claude Code v2.1.219 removed that limit for people with vim editor mode enabled. From then on, both modes displayed the hint and both responded to `←` by opening agent view, the research-preview feature that `claude agents` also launches.